To learn which new tools a public HTTPS page should gain for AI agents, a developer can get a list in which every suggested addition is anchored to the page itself. The anchor is one of three things: a link on the page, a form on the page, or a WebMCP tool that the page has already registered. This list appears under the heading "Recommended tools" in the build plan from WebMCP Evaluator, a Claude marketplace plugin.